**`auto` permission mode in the Claude Agent SDK**

`auto` is one of the permission modes in the Claude Agent SDK, the settings that govern how Claude Code handles the tool calls Claude requests. In this mode, usually called auto mode, a classifier model looks at actions such as shell commands and network requests before they run. For every action it reviews, the classifier either allows it or blocks it. Hooks, deny rules and ask rules are evaluated before the permission mode step, so they still apply. Auto mode works only with the models and providers it supports.